**I'm new to MethodSeal. What kinds of things would I say for its experiment workflow to start?**

The MethodSeal plugin in the Claude marketplace includes "experiment", a hashed/sealed experiment workflow framework, and its description says to auto-invoke it when the operator makes certain requests. The phrases it names include "start an experiment", "pre-register", "design an experiment", "seal the pre-reg" and "run the eval/ablation". Those five are not the whole list, since the description covers other requests as well. An operator who asks to "seal the pre-reg", for example, is making one of the requests on which "experiment" is meant to be invoked automatically.